**Is there something built in for stitching text fragments together?**

*Go developer here. I'm about to write a map that glues `event_delta` fragments into the right content block for a Claude Managed Agents chat UI. Am I reinventing something?*

Probably. Event deltas, the beta Managed Agents feature that previews an agent's text while the model is still generating it, come with an accumulator helper in every SDK that supports them. The helper takes `event_start` and `event_delta` events and does the content-block bookkeeping for you. That field is `Index` in Go and C#, and `index` in the other languages.

Write your own only when you need custom bookkeeping. The manual approach works in any language: hold text in a temporary map keyed by `(event_id, index)`, then discard it when the buffered `agent.message` arrives.